Cleanup in a macOS Zoom Meeting SDK app is tied to the moments when a meeting is left or ended. Both of those transitions should be handled explicitly by the app. That instruction is the third guardrail, listed after keeping the SDK secret off the client and validating delegate callbacks under default and custom UI, in the macOS Join/Start Pattern of the Zoom plugin from anthropics/knowledge-work-plugins.